To check whether inpatient procedures are coded at the right level of detail, an auditor can look at one anatomical system at a time. For the gastrointestinal system, the sample request to Claude is "Find all gastrointestinal resection procedures by body system. Are we coding to the appropriate specificity level?" The wording uses "resection", a root operation term, which suits ICD-10-PCS (Procedure Coding System) because it uses standardized terminology rather than common procedure names. This review by body system is a use of Claude's ICD-10 connector, built on the 2026 code sets.